**Invite link**

The invite link for a Claude organization is located under Organization settings > Organization and access and is one of the ways people can join. Its default depends on the plan: on for Team, off for Enterprise. It isn't available with SSO. Once the organization's purchased seats are all used, each new person who joins through the invite link can add a paid seat automatically, so admins who need to stay inside their seat count invite by email instead.